**`self` copies and MCP server overrides**

A `self` copy comes from the entry `{"type": "self"}` in a `predefined_agents` list, which lets copies of an agent do delegated work in Claude Managed Agents (beta). Agent configuration overrides supplied at session creation can replace the MCP servers of the agent that the session runs, and those of its `self` copies too. Agents referenced by ID in the list are unaffected by the overrides. The `predefined_agents` lists belong to the `multiagent_20261001` type, which isn't available on Amazon Bedrock.